# Zoom SIP trunk and number operations with a single listed scope

Assigning SIP trunks, deleting a SIP trunk, listing SIP trunk numbers, assigning numbers and deleting all numbers each have just one granular OAuth scope, ending in `:master`, in the Zoom plugin's `granular-scopes.md`. That plugin is partner-built for Claude and sits in anthropics/knowledge-work-plugins. The trunk scopes are `sip_connected_audio:write:trunks:master` and `sip_connected_audio:delete:trunks:master`. The number scopes are `sip_connected_audio:read:numbers:master`, `sip_connected_audio:write:numbers:master` and `sip_connected_audio:delete:numbers:master`. Listing the trunks themselves is different, since "List SIP trunks" has two forms:

```
sip_connected_audio:read:trunks:master
sip_connected_audio:read:trunks:admin
```